**Can dropped deltas leave holes in the middle of the text?**

*I hear the Claude Managed Agents server may discard preview chunks when busy. Do I need gap detection, in case chunk 5 vanishes and chunk 6 still arrives?*

Shedding doesn't produce holes. Event deltas (the beta `event_delta` events carrying incremental response text) are best effort, and under load the server might shed them for an event. When it does, the text you already hold is a contiguous prefix of the response, and no further deltas come for that event. The preview ends early instead of skipping and resuming.

Design for truncation: the display may stall partway through the reply. The buffered `agent.message` event still arrives complete, so replace the partial preview with its content.